**Where's the button to start a memory import in Claude? I'm on the older memory setup and can't spot it.**

Claude's legacy memory experience (Memory under Settings > Capabilities, or a "Generate memory from chat history" setting) offers two entry points. The first is in Settings: open Settings > Your Claude, or Settings > Capabilities if you have the older Settings layout, find the Memory section and select "Import." The second is on the home screen, where the "Import memory to Claude" card has a "Get started" button. Both open the same import flow. Imports are available on the web and Claude Desktop, and Enterprise plans on the legacy experience don't currently have them, which may explain a missing option.